# Hosting that stops at 20 MiB

A moving company runs its upload screener on a host whose request body cap is 20 MiB and can't be changed this quarter. The screener is an AI security server for Inference hooks (Claude Enterprise only), and the team now wants it to read the files themselves. File checks are in beta.

Before an Owner turns on **Send file content**, the server must accept bodies up to 64 MiB, far above many servers' default limits. The only alternative is for an Owner to lower **Largest file size (MB)** so that file frames stay under what the server accepts. A frame with content is about a third larger than its file, so a 20 MiB cap calls for a file limit comfortably below 15 MiB.

The lower setting doesn't make prompt frames smaller. Those carry the conversation transcript, and a large one can still exceed the host's cap.